# How to recover when Claude Code can't open Claude Desktop

Claude Code can open Claude Desktop in two ways: the `/desktop` command inside a session (its alias is `/app`), or `claude --desktop` from the shell. Both rely on a system command, and when that command fails, Claude Code reports `Couldn't open Claude Desktop` with the failed command in parentheses. On macOS it can look like this:

```text
Error: Couldn't open Claude Desktop (`open` exited 1: LSOpenURLsWithRole() failed for the URL claude://resume?session=<session-id> with error -10814). Open Claude Desktop and try again.
```

What happens next depends on the entry point. After `/desktop`, your session remains in the terminal. With `claude --desktop`, the message is printed without the `Error:` prefix and the command exits with status 1.

## Steps

1. Open Claude Desktop yourself.
2. Run `/desktop` or `claude --desktop` again.
3. If you want the failed command's full error output on macOS or Windows, repeat the attempt with debug logging on and then read the debug log.

In a session, step 3 is two commands, run in this order:

```text
/debug
/desktop
```

From the shell, it is one command:

```bash
claude --desktop --debug-file <path>
```

## Wording in earlier versions

The text of this error has changed twice. Before v2.1.285, it closed with `Open Claude Desktop and run /desktop again.` Before v2.1.275, the message was `Failed to open Claude Desktop. Please try opening it manually.`, which gave no indication of what had failed.